**Using `"drop_block"` to build a prefix check test that can fail**

`prefix_mismatch_behavior: "drop_block"` makes the Claude API drop thinking blocks whose preceding content changed, and the response lists all of them. To test with it, send the setting and the beta header `thinking-binding-controls-2026-08-01` on each request of a session, to a model with preserved thinking such as `claude-opus-5-6`.

```json
{
  "thinking": {
    "type": "adaptive",
    "block_binding": {
      "prefix_mismatch_behavior": "drop_block"
    }
  }
}
```

Change something deliberately, for example by adding a `system` prompt on the third request only. Confirm that `input_transformations` lists the thinking blocks positioned after the change. An empty list means you should check that the history contains a thinking block.